Years ago, the Vault admin at a shipyard enabled a KV version 2 secrets engine at the path `apps` and had the yard's own certificate authority sign Vault's certificate. Now the parts-lookup agents on a self-hosted Claude Managed Agents server should keep their vault credentials there.

The HashiCorp Vault settings apply only with `secret_store.type: hashicorp_vault`. `secret_store.address` (`CMA_SECRET_STORE__ADDRESS`) is Vault's `https://` URL and is required. `secret_store.mount` (`CMA_SECRET_STORE__MOUNT`), the engine's path, defaults to `secret`, so the yard overrides it. `secret_store.ca_cert_file` points to a PEM file with the authority that signed Vault's certificate and has no default.

```yaml
secret_store:
  type: hashicorp_vault
  prefix: parts/
  address: https://vault.example.com
  mount: apps
  ca_cert_file: /etc/cma/yard-ca.pem
  token_file: /run/vault/token
```

`secret_store.namespace`, also without a default, names the Vault Enterprise namespace that holds the mount and the login method. The yard has none.